**I want a report of people who haven't accepted their Claude Enterprise invitation yet. Does the list call return only the open ones?**

Not by default. The Admin API's `GET /v1/organizations/invites` covers three states, `pending`, `accepted` and `expired`, with the most recent invites first. To narrow it, add the `statuses[]` parameter. For your report that is `statuses[]=pending`. For several states, repeat the parameter once per state.

The unfiltered call in the Python SDK prints each invite's state:

```python
client = anthropic.Anthropic()

invites = client.organization.invites.list(limit=20)

for invite in invites:
    print(f"{invite.id}: {invite.email} ({invite.status})")
```

Listing is a read operation, so the Enterprise Admin API key needs `read:members`.